Free wording is right for the computer use action that failed, but not for the ones queued behind it. With `computer_toolset_20260801` on the Claude API, every later block in that response receives an error result whose text is exact, with only the ID changing to match the call:

```json
{
  "type": "tool_result",
  "tool_use_id": "toolu_017nJn3RgSCkTMwuZDb4uUov",
  "toolset_name": "computer",
  "is_error": true,
  "content": "Not executed: an earlier computer action in this turn failed."
}
```

The browser use tool uses a separate message for this purpose. The sentence above is the computer use halt text.